CreateAgent needs very little to be complete in Claude Managed Agents (beta): a `name` of 1 to 256 characters and a `model`. No other field of the body is required.

```json
{
  "name": "release-notes-writer",
  "model": "claude-opus-5-6"
}
```

The bare string above is one way to write `model`. The other is an object of the shape `{id, speed?, effort?, inference_geo?}`, in which `id` names the model and the three fields marked with a question mark are optional.